Two developers maintain a Claude-based contract summarizer. One rewrote the system prompt and ran the eval again, and the other wants to see the exact lines that changed next to the new scores. So far they have been pasting old and new text into a chat thread.

Evals built with `/claude-api build-eval` carry this in a file named `change.patch`. It belongs in each non-baseline variant directory, such as `v1` or `v2`, where a variant is one tested version of the app. The file is a unified diff of the harness files that were edited, here the prompt file. The diff is cut against the project's real source paths, so it names the files as they exist in the repository.

The report builder uses `change.patch` for the diff view in the report's Harness Changes panel. Without the file, that panel has no diff view.